Submission looked fine, yet the result came back as an error when the batch ended. The developer of an audio-drama app had asked Claude Sonnet 5.6 for a full season's script through the Message Batches API, Claude Platform's asynchronous bulk API, with `max_tokens` set to 250,000 and the `output-300k-2026-03-24` beta header attached.

The model choice explains the failure. That header turns on extended output (beta), which raises a batch request's `max_tokens` cap from 128,000 to 300,000, but on Claude Sonnet 5.6 and Claude Opus 5.6 a request for more than 128,000 output tokens fails whether or not the header is sent. The error might not show up until the batch ends.

The developer can keep `max_tokens` at 128,000 or below on those two models, or switch to a model with a batches ceiling in the output limits table. Claude Opus 5.5 (`claude-opus-5-5`) accepts extended output requests.